A developer at a furniture maker is clicking through enrollment questions for a staff-only design assistant and considers picking the broader usage option "just in case," planning to change it later. During setup of Enterprise Frontier Safeguards (EFS), in beta on Claude Platform, that guess is costly.

The Verification Portal's question about use offers **Internal use** (only your team uses Claude) and **Customer use** (outside people use your product), and the answer can apply immediately. Moving to **Customer use** ends any access that is limited to internal use, and some requests can be blocked as a result. He couldn't return to **Internal use** on his own. The same goes for a record that an organization doesn't process protected health information (PHI), which he can't remove. Both cases go through Anthropic support.